An event producer wants the host shown first and two presenters right after, set together in one step when a panel begins. The developer on her team asks which calls to make and in what sequence.

The Zoom Meeting SDK's Windows-only `ISetVideoOrderHelper` sets the gallery-view order with a three-step transaction pattern, as the Zoom plugin's Windows Meeting SDK guide shows. First, `SetVideoOrderTransactionBegin()` starts the transaction and clears any previously prepared order. Next, `AddVideoToOrder(userId, position)` is called once for each user. Finally, `SetVideoOrderTransactionCommit()` commits the transaction. The begin and commit calls each return an `SDKError`, which the app compares with `SDKERR_SUCCESS`.

```cpp
#if defined(WIN32)
SDKError err = orderHelper->SetVideoOrderTransactionBegin();
if (err != SDKERR_SUCCESS) return;

orderHelper->AddVideoToOrder(hostUserId, 0);
orderHelper->AddVideoToOrder(presenter1Id, 1);
orderHelper->AddVideoToOrder(presenter2Id, 2);

err = orderHelper->SetVideoOrderTransactionCommit();
if (err != SDKERR_SUCCESS) {
    // Commit failed
}
#endif
```

The guide adds that only a host or co-host can set the video order for all participants.